**`constraints/iam.allowedPolicyMemberDomains` and EFS storage**

`constraints/iam.allowedPolicyMemberDomains` is a Google Cloud constraint that lists whole organizations only. If it applies to the project holding your bucket for Enterprise Frontier Safeguards (EFS, a Claude Platform beta), choose one of two options:

1. On that project, enforce `constraints/iam.managed.allowedPolicyMembers` with your own organization and the required accounts (Anthropic's service accounts and the project's Cloud Storage service agent), then override `constraints/iam.allowedPolicyMemberDomains`.
2. Take the constraint off the project, apply the Terraform setup file, and put the constraint back.

The second option has to be repeated at any later apply that adds or replaces a grant.